Selecting a particular tool can happen in the API request itself, not only in the prompt text. The Claude Cookbook recipe on extracting structured JSON with tool use (April 3, 2024) does so in its example for JSON with unknown keys. The Python call to `client.messages.create` still carries `tools`, `model`, `max_tokens=4096` and `messages`, and adds a dictionary with type `"tool"` and the tool's name. That dictionary is the value of `tool_choice`:

```python
tool_choice={"type": "tool", "name": "print_all_characteristics"}
```